**Azure subscription linked to an Anthropic org: what does it cover?**

One platform: Claude in Microsoft Foundry. The link shows Anthropic that you administer the subscription, so that programs your organization is approved for can apply to Claude in Microsoft Foundry there, provided the platform offers the program. AWS accounts and Google Cloud projects each cover two platforms, while an Azure subscription covers just this one.

There is an exception to linking it yourself. If your own customers use Claude through your product on Claude in Microsoft Foundry, don't link the Azure subscription. Your Anthropic account team links your Foundry organization instead.